The data-visualization skill in Anthropic's Data Analyst plugin sets a floor on how small chart text may be. Labels must be at least 10pt, and titles must be at least 12pt. These minimum sizes belong to the skill's general accessibility guidance, which also covers contrast, labeling, and whether a chart works when printed in black and white.